**Workspace fields empty after archiving a federation rule**

Q: Archived a federation rule and now `workspace_ids` is empty. Bug?

A: That is expected behavior in the Claude API. A federation rule, which binds an external OIDC identity to Anthropic, has workspace targeting that says where it is enabled. Archiving the rule with `POST /v1/organizations/federation_rules/{federation_rule_id}/archive` clears that targeting, and two fields are emptied: `workspace_ids` and the legacy `workspace_id`. So an archived rule no longer shows those values. If you want a record of which workspaces the rule pointed at through those fields, note them down before you make the archive call.